**Q: If we want to look at the data partway through the trial, what does Anthropic's clinical-trial-protocol skill have the protocol spell out, and who does the looking?**

Those mid-trial looks are planned interim analyses, covered in protocol Section 9.4.6. The skill, from the anthropics/healthcare repository, has the protocol state three things: the purpose (efficacy, futility or safety monitoring), the timing (a percentage of enrollment, a number of months or a number of events), and how many looks there will be (1, 2 or more).

The DSMB, the trial's data and safety monitoring board, conducts the analyses. Investigators and the sponsor stay blinded. After reviewing the results, the DSMB recommends continuing, modifying or terminating the trial.